A project tag key that the organization hasn't created behaves in two opposite ways inside a Usage and Cost Analytics API filter (beta header `analytics-usage-cost-2026-08-24`). Assuming no key named `division` exists:

```
tags[claude_project][division][]=retail
tags[claude_project][division][]=
```

Sent alone, the first line names a value and matches nothing. The second line is an empty entry, the form that selects usage with no value for a tag, and sent alone it matches all usage.